Once a Claude API conversation has been summarized through on-demand compaction (beta), its history includes a signed `compaction` block, and each request that carries this block has to keep sending a beta header. Setting the header only on the first call, the one that requests the summary, is not enough. The value to send on both the summary request and the follow-up requests is `compact-2026-09-04`.